# How to pause and resume an RFQ inquiry in claude-for-manufacturing

Chain 1 of Anthropic's claude-for-manufacturing plugin runs from RFQ (request for quote) to quote, and it waits days for a customer to answer. The intake form contract (version 7) makes the intake form itself the state that carries across sessions.

**To pause**

1. Save the form on the private Open work page as `inquiries/<customer-slug>-<rfq_reference>.intake.txt`. It never goes in the workspace or the export folder.
2. Keep `open_questions` word for word, numbered as sent.
3. Add one pipe-separated line to the page's `## Open inquiries` block:

```
- EH-RFQ-0912 | Example Hydraulics | file: inquiries/example-hydraulics-EH-RFQ-0912.intake.txt | paused_at_step: 5 | waiting_on: customer answers to Q1-Q3 | stale_after: 2026-11-17 | bid_decision_state: draft
```

The order is fixed: reference, customer, file on the page, `paused_at_step`, `waiting_on`, `stale_after` as an ISO date, and `bid_decision_state`. The last item lets a stale check avoid resurfacing a declined inquiry.

**To resume in a new session**

1. Bring in the Open work page and read the line for that reference.
2. Open the form from the page's copy.
3. Match the customer's answers to the numbered questions, which requires no guessing because the wording was preserved.
4. Continue at `paused_at_step` instead of starting the inquiry again.

**If an estimator had already confirmed**

Compare the re-scored recommendation with `bid_decision_basis`, the record of what the estimator ruled on. When the new answers change it for the inquiry or for any line, `bid_decision_state` goes back to `draft`, as does the changed line's `line_bid_decision`. `bid_decision_reset` states what changed, and Gate 2 is asked again with the change named. A decline is not reset like this; reopening one is a new decision.

**To finish**

On quote, decline or withdrawal, move the line to `## Closed` with the date.